`TestBase` is the base class for the generated tests in `anthropic-sdk-csharp`, the repository of Anthropic's official C# SDK. Hand-written tests do not inherit it. They are plain xunit classes laid out as arrange / act / assert. The repository's `CLAUDE.md` adds two conventions for them: `Xunit` is available as a global using, and async SDK calls made in a test take this token:

```csharp
TestContext.Current.CancellationToken
```